**Q: I assumed a task budget on the Claude API is a kill switch that cuts the model off at the limit. Correct?**

That is a misreading. A task budget is advisory: the model sees the budget and paces its work against it, so the budget steers the model without stopping it. This visibility is why task budgets are the budget control that saves money per task, unlike hard stops such as a Managed Agents session budget, which only cap the damage.

Since nothing forces a halt, verify on your own workload that the model keeps to the budget. Task budgets are in beta and are not available on every current model, so confirm that yours supports them before wiring one in. Expect a tradeoff too: in measured coding runs, tighter budgets cost some pass rate.